To move a group from `available` to `not_available` for an organization-owned plugin, an admin sends a body containing just that new value; `required` and `auto_install` are the other two choices. No lookup is needed first, since the same request creates a missing setting, updates an existing one, and does nothing when the value already matches. The value goes in the mandatory `installation_preference` field of `POST /v1/organizations/plugins/{plugin_id}/installation_settings/{target}`, a Claude Enterprise Plugins API endpoint that takes an Enterprise Admin API key with `write:plugins` and returns the setting.

```json
{ "installation_preference": "not_available" }
```